To drop a shape, line, or text box onto a Claude Slides slide from the keyboard, first make sure you aren't typing and that focus is outside the formatting toolbar and properties panel. Then press one key: a rectangle is R (Shift+R for rounded), an oval is O, a diamond is D, a line is L (Shift+L for a connector), and a text box is T. Whatever you add arrives selected. Undo takes it away, using Cmd+Z on Mac or Ctrl+Z on Windows, but a fresh text box is open for typing and needs Escape first.